**`extract_plan_from_claude_dir`**

`extract_plan_from_claude_dir` is a Python helper in the Claude Cookbook chief of staff notebook (September 2025) that recovers a Claude Agent SDK plan-mode plan from `~/.claude/plans`. It orders the `*.md` files there by modification time, newest first, and opens only the top one. The result is `(None, None)` if the directory does not exist, contains no plan files, or its newest file is older than `max_age_seconds`, which defaults to 300 seconds.

```python
plan_files = sorted(
    glob_module.glob(os.path.join(claude_plans_dir, "*.md")),
    key=os.path.getmtime,
    reverse=True,
)
if not plan_files:
    return None, None
most_recent = plan_files[0]
```